Substantial merit, debatable, weak, or frivolous: one of these four ratings is what an inbound demand letter receives after its merits are reviewed in the claude-for-legal litigation-legal plugin. Claude is instructed to state the verdict bluntly, on the reasoning that the person reading it is sorting the letter at the triage stage and is not drafting a brief. The scale and the instruction both come from Anthropic's `/demand-received` skill.